**Q: I assumed Anthropic runs my function for me once I list it in `tools` on a Message Batch request. Isn't that how it works?**

Not for client tools, which are the ones you define yourself with a `name` and an `input_schema`. Claude only asks for the call by returning a `tool_use` content block:

```json
{"type": "tool_use", "id": "toolu_01D7FLrfh4GYq7yT1ULFeyMV", "name": "get_stock_price", "input": {"ticker": "^GSPC"}}
```

You run `get_stock_price` with that input in your own code, then send the answer back in a subsequent `user` message as a `tool_result` block:

```json
{"type": "tool_result", "tool_use_id": "toolu_01D7FLrfh4GYq7yT1ULFeyMV", "content": "259.75 USD"}
```

The `tool_use_id` repeats the `id` of the `tool_use` block it answers. Server tools, such as the web search tool, are a separate type, and each has its own behavior.